**Which field answers which question about a memory change**

When a change was written is in `created_at`, who made it is in `created_by`, and what kind of change it was is in `operation`. The affected memory and store are `memory_id` (`mem_...`) and `memory_store_id` (`memstore_...`), while `id` (`memver_...`) identifies the record itself. The memory's state appears in `path`, `content`, `content_sha256` and `content_size_bytes`, and redaction in `redacted_at` and `redacted_by`. An object with these fields has `type` set to `"memory_version"` and appears in responses of the Claude API's beta List Memory Versions endpoint.